**`type`, `currency` and the cap field in a `budget` object**

A `budget` object in Claude Managed Agents (beta) has a `type` field that is always `"limit"` and a cap field named `max_list_cost`. Within the cap, `currency` takes an uppercase ISO-4217 currency code, and `USD` is the only one supported. SDK spelling differs by language: Java and PHP call the cap field `maxListCost`, while C# and Go call it `MaxListCost`.